**Q: Reworking our Claude integration for preserved thinking feels like pure overhead. Do we gain anything from leaving earlier turns alone?**

You gain cost and speed benefits. When thinking blocks (encrypted records of Claude's reasoning) and their context stay consistent, the Messages API can reuse cached prompts more often, which reduces both costs and response time. You also avoid the error that preserved thinking returns on covered models and accounts, such as any API account using Claude Fable 5.2 or Claude Mythos 5.2, when the system prompt, tools, or messages before a thinking block change. The workaround of dropping affected blocks runs the other way, since it can significantly increase output tokens and is meant only as a stopgap.